**Types and immutability in the Anthropic Ruby SDK**

The `anthropic` gem is the official Ruby SDK for the Claude API. The style notes in the CLAUDE.md contributor guide of its repository, anthropic-sdk-ruby, open with the rule that type safety comes first. Three moves weaken typing: lowering a file's `# typed:` sigil, widening a signature to `T.anything` or `untyped`, and comparing enum values as bare strings. The guide accepts that each is occasionally necessary, but it reads them as a usual sign that the code should be restructured. The preferred remedies are to narrow by class, to keep `@param`/`@return` tags and the rbi/rbs types precise, and to leave coercion to the converters.

Sorbet, one of the type checkers in the lint step, has a narrow role. Its `T.*` helpers belong in `rbi/` alone, because the gem never loads `sorbet-runtime`. A call to `T.must`, `T.cast`, `T.let` or `T.unsafe` placed in `lib/`, `examples/` or `test/` gets through type checking and then raises `NameError` once the code runs.

What Sorbet reads also lines up with how code branches. It doesn't read `lib/` or `test/`, and pattern matching is the house idiom in those directories. The typed examples use `case … when`.

A companion rule covers state: whatever is presented as immutable should actually be immutable. Constants and lookup tables are frozen. Values handed to user code are deep-frozen with `Util.deep_frozen_copy`, which is what the middleware path does for `APIRequest`. Arrays and hashes supplied by a caller are copied with `dup` before the SDK stores them, and the SDK doesn't give out references through which a caller could mutate state that is presented as fixed.